# Design Note: Tracking Connector Token Rotation per Tunnel

**Goal.** An internal service runs several tunnels and must notice when a tunnel's connector token, the credential used to run that tunnel, has been rotated (replaced with a new value).

**API choice.** The service calls the Claude API's Tunnels API under `/v1/tunnels`. It avoids the Admin API endpoints at `/v1/organizations/tunnels`, because the Tunnels API supersedes them and they stay available only for a migration window. The accepted risk is that the Tunnels API is in research preview and may change without a deprecation period. All calls go through one module, which sets the required `anthropic-beta: mcp-tunnels-2026-06-22` header.

**Two identifiers, two meanings.** The Reveal Tunnel Token endpoint, `POST /v1/tunnels/{tunnel_id}/reveal_token`, involves two IDs that must not be confused:

- `tunnel_id` is the endpoint's only path parameter. It is a string of the form `tnl_...` and names the tunnel.
- `id` is a string in the returned `BetaTunnelToken` object. It identifies the current token value, holding steady while that value is in place and changing when the token is rotated.

**Mechanism.** The service keeps a table that maps each `tunnel_id` to the last token `id` that it saw. On every check it reveals the token and compares the returned `id` with the recorded one. A match means that no rotation happened. A mismatch means that the token was rotated, so the service takes the new `tunnel_token` value from the same response and records the new `id`. The table never holds `tunnel_token`, because comparing `id` values is enough to detect the change.